The address of an MCP server and the credentials for it travel in two separate requests in the Claude Managed Agents beta. Authentication for MCP, along with environment variables, comes from vaults named when the session is created:

```json
{
  "agent": "agent_abc123",
  "environment_id": "env_abc123",
  "vault_ids": ["vlt_abc123"]
}
```

That optional field is `vault_ids`. The server itself, such as `{"type": "url", "name": "github", "url": "https://api.githubcopilot.com/mcp/"}`, belongs to the agent definition under `mcp_servers`.